"couldn't make out the tonnage at 0:47 — confirm before this goes out." That sample flag shows what Claude is told to write, in place of a guess, when a recording is unclear on a number: a timestamped request to confirm before the proposal is sent. A related instruction covers owners who interrupt or correct themselves mid-thought. The corrected figure is the one to use, and the item they nearly missed earns a note. Both instructions are the voice memo guidance in the proposal-builder skill, part of Anthropic's Small Business plugin.